Zoom Auto Dialer has one subgroup, Prospect Management, in the granular OAuth scopes reference that comes with the Zoom plugin in Anthropic's knowledge-work-plugins repository. That subgroup's table holds a single row with a single scope:

```
zoom_auto_dialer:update:prospects:admin
```

The reference shows no `:master` counterpart and no unsuffixed version for it, unlike groups such as Zoom Account Roles, where each endpoint has three variants.